An invoice-processing service asks Claude for vendor, date and total as fields that follow a JSON schema, using structured outputs. Once in a long while, the accounting import rejects a record whose shape is wrong, and the developer wants a way to spot such replies as they arrive.

The Claude Messages API can report this case itself. Every successful response has a `stop_reason` field that says why Claude stopped generating. On models later than Claude 5.5, that field can hold `schema_enforcement_failed`, which means the output of a request using structured outputs or strict tool use doesn't match the schema. The case is rare. When it appears, throw the response away and leave any tool calls in it unexecuted. In Python:

```python
if response.stop_reason == "schema_enforcement_failed":
    print("Output did not match the schema; discarding this invoice result")
```